**`ENOSPC: no space left on device, open <path>.output`**

This bare operating-system error is an example of what Claude Code returned before v2.1.305 when it couldn't start a command because the disk was full. Claude Code saves each Bash and PowerShell command's output to a file under its temporary directory, and a command doesn't start if that file can't be created. In those versions the result held only the operating system's text, with no explanation from Claude Code added to it.